Keeping track of sources and revisions, researching macro releases with explicit evidence, and using data tools for currencies and economic indicators are three separate jobs, and each one has its own skill in a single Claude plugin. In that order, the skills are research-provenance, macro-evidence and fxmacrodata. All three are included in FXMacroData, a plugin listed in the Claude marketplace.